**Preventing leftover volumes and Secrets**

To stop volumes and Secrets from outliving deleted sandboxes after a self-hosted Claude Managed Agents migration on GKE, change the owner's API version on PVCs, Secrets, pods, and Services from `agents.x-k8s.io/v1alpha1` to `agents.x-k8s.io/v1beta1`:

```bash
for object in $(kubectl -n cma get pvc,secrets,pods,services -o jsonpath='{range .items[?(@.metadata.ownerReferences[0].apiVersion=="agents.x-k8s.io/v1alpha1")]}{.kind}/{.metadata.name} {end}'); do
  kubectl -n cma patch "$object" --type=json -p '[{"op":"replace","path":"/metadata/ownerReferences/0/apiVersion","value":"agents.x-k8s.io/v1beta1"}]'
done
```

Repeated in every environment's namespace, this owner-reference update is step 6 of the move to Agent Sandbox `v1beta1`.